**Q: I keep my files in Kiteworks and heard there's some way to hook it up to Claude. What is that thing called, and where do I find it?**

It is called the Kiteworks MCP Server, and it is a plugin listed in the Claude marketplace at claude.com/marketplace/plugins/kiteworks-mcp-server. The listing describes its purpose as securely connecting AI assistants to your Kiteworks instance for file, folder, and search operations, and the page has an "Add to Claude" button. MCP stands for Model Context Protocol, which is the protocol that the server uses to let an AI application interact with your Kiteworks instance.